At a travel booking company, the on-call engineer keeps a personal checklist for outages: work out how bad it is, tell people what is going on, and write the review afterward. The last step always stalls, since piecing together the order of events from a busy chat channel is slow.

The `/incident-response` skill in the Engineering plugin for Claude Cowork covers the same three stages. It runs an incident response workflow: triage, communicate, and write the postmortem (the after-the-fact review of an incident). The skill is already structured to walk an incident channel and reconstruct a timeline, which is the part she dreads. She adds the Engineering plugin, connects Slack so Claude can read the channel, and runs `/incident-response`. The skill is a starting point, and she can later customize it with practices from her own checklist.